**What's the `status` field on a `tool_result` for?**

*Spotted it in a teammate's code. I thought each call got exactly one result, sent once the tool was done.*

That field supports async tool calls in the Claude API. A `tool_result` block is your answer to a tool call from Claude, and `status` is an optional field on it. When a custom tool is slow, `status` lets you answer the call before the tool has finished, then deliver the actual output in a later `tool_result` block. One call can therefore have more than one result block. The first must still immediately follow Claude's tool use message, while later ones go in later messages. Async calls also place further requirements on the request and on your loop, so the field alone is not the full setup.